Binder-gauntlet's honest-limits language has a single caveat on scope for the design dossier that the skill produces for de novo miniprotein binders. It reads: "Not checked (section 9) lists everything this dossier does not cover; absence from the flag lists above is not evidence of absence." The skill is part of Anthropic's life-sciences GitHub repository, and the sentence is kept in `references/honest-limits.md` for Claude to use verbatim or close to it.